The `theme` fields in the `k12-lesson-plan-creation` skill's `lesson.json` (anthropics/k12-teacher-skills) are `primary`, `title_size` and `body_size`. On the Word path, where the file is rendered into Word documents, they apply to every document. Those Word documents use minimal color so that they print cleanly in black-and-white, and the skill says not to set per-section or per-phase colors.